**Q: In the sample `AuthSystem` from Anthropic's guide "Scaling agentic coding across your organization," what stops someone from resetting a password with an ordinary access token?**

A check on the token's `type` claim stops it. After decoding the JWT (JSON Web Token), the helper `_verify_reset_token` rejects anything not marked `reset`:

```python
if payload['type'] != 'reset':
    return {'valid': False, 'error': 'Invalid token type'}
```

An access token carries the type `access`, so it fails here. The `reset_password` method then turns an invalid result into an exception:

```python
token_data = self._verify_reset_token(reset_token)
if not token_data['valid']:
    raise AuthenticationError("Invalid or expired reset token")
```

With a valid reset token, `reset_password` validates the new password, hashes it with `bcrypt` and stores it through `self.db.update_password`.